A turn marked "not evaluated" during a replay of captured Claude conversations can be explained by a missing field. Entries of type `thinking_mismatch_allowed` (a thinking block failed the preserved-thinking prefix check but was still delivered) only reach requests where `thinking.block_binding.prefix_mismatch_behavior` is absent. A replay tool that sets the field on all its requests, with the beta header `thinking-binding-controls-2026-08-01`, can therefore read such an entry as evidence that the field was removed in transit. That is the logic of `drop_block_probe.py`, which then calls the whole run inconclusive.